**The four artifact keys listed in Claude Desktop v7.37095.0**

`artifactsEnabled`, `artifactsDesignEnabled`, `artifactsSlidesEnabled` and `artifactsDesignSystemPlugins` are Beta managed configuration keys that Claude Desktop v7.37095.0 (2026-11-24) added to the configuration reference. The first three are booleans, described as Allow Artifacts, Allow Design and Allow Slides. The fourth is a string array described as Design systems. The app knew the keys before they were listed: versions from 4.16336.0 already read the three booleans, and versions from 5.11492.0 already read `artifactsDesignSystemPlugins`.